Biomni, a Claude-powered agent for biomedical research, has two sets of benchmark results in Anthropic's customer case study. On the LAB-bench DbQA and SeqQA benchmarks, it achieved human-level performance. On Humanity's Last Exam and 8 biomedical tasks, it reached state-of-the-art performance. These claims come from the case study, which does not name the Claude model version used.